Someone who needs a chart or diagram during a conversation with Claude can have it built on the spot, a feature Anthropic's product overview calls interactive visuals. For finished work, Claude delivers polished files that remain editable and come ready for review. When the goal is a design, slide deck or document that matches a brand and can be shared, the output is called an Artifact, and it can be revised by hand or by asking Claude for changes.